**Q: I was reading a social studies plan from the `k12-lesson-differentiation` skill and the At column in the "Entry point / grounding" row had only a dash. I assume that's intended?**

Yes, the template in Anthropic's skill sets the At cell of that row to "—". The other two cells in that row of the teacher plan's Tier Design table have specific content.

For Below (Group A), the cell names the 4–6 key vocabulary terms being addressed and gives the status of the sourcing routine, which is either scaffolded via a named type of annotation frame or already established.

For Above (Group C), the cell gives the forward standard from the state's vertical alignment, cited by its code plus a gist of at most 10 words.